**`removal_started` on draining External Storage**

`removal_started` is a boolean in the `draining` status of External Storage, the Claude API's beta feature for buckets in the organization's own cloud account. It defaults to false. It turns true once a delete has started removing the storage, and that removal can't be undone. From then on the storage can't be attached to a Workspace, and another delete finishes the removal.

```json
"status": {
  "type": "draining",
  "healthy": true,
  "last_checked_at": "2024-10-30T23:58:27.427722Z",
  "removal_started": true
}
```